Viktor built a side panel for Claude Code that opens on its own when tests start failing. It appears on his wide monitor, but a colleague whose terminal is 120 columns wide never sees it.

The panel is a pane opened by a mod, a plugin with event hooks. A pane opened without the user asking is placed only from 144 terminal columns. After the user has opened it once, the threshold drops to 110 columns.

At 120 columns, the colleague is below the first threshold and above the second. She can widen the terminal to 144 columns, or open the pane herself once, after which 120 columns is enough for it to be placed unprompted. In a terminal narrower than 110 columns, an unrequested pane is not placed in either case.